The `version` parameter of the Zoom Apps SDK's `zoomSdk.config()` call indicates which SDK API version the app expects. It is not the version of the NPM package `@zoom/appssdk`. The Zoom plugin's zoom-apps-sdk migration guide explains that the parameter helps Zoom maintain backward compatibility, and it advises using the latest supported version.

```javascript
await zoomSdk.config({
  capabilities: [...],
  version: '0.16'  // API version, not NPM package version
});
```